**Two consequences of turning away an upload request (Inference hooks file checks, beta)**

A file can go through with no inspection, and prompt checks can end up stopping, when an AI security server rejects an upload request (a file frame) instead of returning a verdict. The first happens if the Claude Enterprise organization's failure handling is **Allow the request**. The second happens because, outside shadow mode, each rejection counts toward the circuit breaker, whose trip halts prompt checks along with file checks. Answering with HTTP `413` is no exception. Inference hooks treats every such rejection as a webhook failure.